The `/seo-audit` skill in Anthropic's Marketing plugin (GitHub repository anthropics/knowledge-work-plugins) treats competitors as an optional input to its search engine optimization audit. If the user names none and the chosen audit type requires competitor data, the skill instructs Claude to use web search to identify 2-3 likely competitors, basing the choice on the user's domain and keyword space.